A freelance bookkeeper is choosing between two emails to a restaurant owner who has never heard of her. One is long and implies a familiarity that doesn't exist. The other is a few sentences that make no such pretense, and she worries that it looks too thin to send.

The Slop Test, a draft-checking reference file in the outreach-composer skill of Anthropic's Small Business plugin, favors the short one when there is genuinely nothing specific to reference. It claims that an honest cold email at 40 words outperforms a fake-warm one at 120 words. It adds a second point: the honest version does not cost the business owner credibility if the prospect ever compares notes. In such cases the file directs Claude to write the shorter, honestly cold message and to tell the owner that it is cold.